**Q: I came across something called Synthflow in the Claude marketplace. What is it?**

Synthflow is a service for building and operating AI voice agents, meaning agents that make and take phone calls. The item in the Claude marketplace is Synthflow's connector, which brings a user's Synthflow workspace into their AI assistant so that those phone agents can be set up and managed from a conversation. The listing sums this up in its tagline: "Build and manage AI voice agents from chat." It has an "Add to Claude" button. The agents handle calls in both directions, placing them as well as answering them.